Some applications need Claude to work a problem out first and reply afterward. Their developers may also want control over how much of the reasoning they see. Claude Platform covers both needs with one feature, called thinking: Claude reasons ahead of its answer, and the amount of visible reasoning is the developer's choice. The Claude API request field that configures it has the same name, `thinking`.